A new stop reason reached the Anthropic Go SDK (anthropic-sdk-go) in two steps during December 2026. Its name is `schema_enforcement_failed`: version 2.26.0 (2026-12-21) introduced it as a stop reason, and version 2.27.0 (2026-12-22) put it into the beta `stop_details` types. The 2.26.0 release was also the one that brought thinking titles (beta) and two models, `claude-sonnet-5-6` and `claude-opus-5-6`.